A creative practice is not described and evaluated in a single pass in Claude Academy's "AI Fluency for Creative Work" course. The practice is split into three layers, and the cycle of articulating it and deriving explicit standards happens separately for each one. That cycle is the Description and Discernment loop, so a creator ends up running three loops. The layers they belong to are named Product, Process, and Performance.